**HTTP 403 on a state mismatch**

HTTP 403 with the text "Invalid state parameter - possible CSRF attack" is the response an OAuth callback gives when the `state` in the query string differs from the one held in the session. CSRF means Cross-Site Request Forgery. Because the handler returns at that point, the authorization code is exchanged for tokens only when both values match.

```javascript
const { code, state } = req.query;
const sessionState = req.session.oauthState;

if (state !== sessionState) {
  return res.status(403).send('Invalid state parameter - possible CSRF attack');
}
```

The check belongs to the `/callback` route shown on the OAuth state-parameter page of the Zoom plugin for Claude, in anthropics/knowledge-work-plugins.